Platform support for refusals and fallback pricing is listed as stable in each place below. The pricing covers which declined Claude requests are billed and what a retry on another model adds.

- Claude API
- Amazon Bedrock
- Amazon Bedrock (bedrock-runtime)
- Claude Platform on AWS
- Claude Models on Google Cloud (Anthropic managed)
- Claude Models on Google Cloud (Google managed)
- Microsoft Foundry

The billing rules for refusals apply on every platform.